A university's IT group is adding a course-catalog MCP server to its Claude Enterprise MCP tunnel. When the tunnel was first built, an administrator issued the proxy a certificate that lists just two hostnames, one for each server in use then. The group wonders whether that certificate can stay.

A new route, which maps a name to an internal server, brings a new hostname, and the proxy's server certificate must cover it. What to do depends on the kind of certificate. A wildcard certificate, such as the one from the setup component, already covers the route's new hostname and needs no work. Any other kind has to be renewed with a certificate that also covers it.

The university's certificate isn't a wildcard, so the group renews it with one covering the two existing hostnames plus the catalog's. This check comes before adding the route.